An emoji added to a Slack thread can become a merge request, ready for team review, within minutes. The emoji triggers Claude, which analyzes the context and generates the code before creating the request. Zapier's CTO built this system, according to Anthropic's case study on the company, which also reports that Zapier's engineers were quick to take up Claude Code for work spanning code generation and automated merge requests.